`user_profile_not_found` and `sandbox_egress_restricted` are two of the error codes that the Claude API's Create Workspace endpoint (`POST /v1/organizations/workspaces`) can return. The first, `user_profile_not_found`, comes with HTTP status 400. The second, `sandbox_egress_restricted`, comes with HTTP status 403. Both appear as the value of `error.details.error_code` in the response body.